An agent that schedules shifts for a restaurant chain keeps miscounting hours on overnight shifts. Its instruction file has grown four paragraphs about midnight, and the developer expects the next tuning round to add a fifth.

In `/claude-api hillclimb`, the loop that edits a Claude app and re-runs its eval each round, a proposed change does not have to be prose. If a concrete helper script, a code snippet or a worked example would guide the model better than another paragraph of instructions, that is the change to write.

For the scheduler, a round could add a small script that computes shift length, or a worked example of a 10 p.m. to 6 a.m. shift. The eval then shows whether the change moved the target. The form of the change is chosen freely unless the user objects, and anything on the user's off-limits list stays untouched.